Claude for PowerPoint is an add-in that helps users move faster on a range of presentation tasks. Typical uses include building a board deck from scratch, adding a section to a client deliverable, converting a text-heavy draft into something visual, and reviewing a deck before a meeting. The list covers creating new decks, changing existing ones and reading what others have made.